**Request IDs in fallback credit support requests**

Request IDs are what support should receive when asked about a fallback credit problem, and two are involved: the ID of the refusal and the ID of the retry. Fallback credit is a beta feature of Claude Platform, with the header `fallback-credit-2026-07-01`. It lets a refused request be retried on another model without paying to cache the conversation twice.